On Claude Platform, linked cloud accounts come in three kinds, one for each cloud: an AWS account, a Google Cloud project, and an Azure subscription. Each is an account that an organization has proved it administers, so that its Anthropic programs can apply where it uses Claude. The proof is a short setup that runs in the cloud. Because only someone who administers the account can run that setup, a completed link shows Anthropic whose account it is.